# Trust and limits for apps in Claude's interactive connectors

When an interactive connector shows an app in a Claude conversation, such as a dashboard from an analytics tool, the app comes from the connector's developer. That developer is responsible for the content shown. A user should therefore trust the app only as far as they trust its developer.

## Reading the label

A connector's verification label indicates how closely Anthropic has reviewed it. The labels are Verified, Community, and Custom. The Custom label means that the connector was added by its address, not from the Connectors directory, and that Anthropic hasn't reviewed it. While an app is open, Claude can also mark the connector **Unverified**, and this mark goes with the Custom label.

## Limits that apply to every app

Whichever developer built it, an app operates inside four limits set by Claude:

| Area | Limit |
|---|---|
| Where the app runs | In a sandboxed frame |
| What it can contact | The connector has to declare in advance which external domains its app needs |
| What it can do in the connected service | What the user allowed when connecting the connector |
| Camera and microphone | On iOS, only after the user allows it; on Android, not at all |

The third limit matters because an app can use its own connector's tools without a prompt, for instance when the user selects something in it, and the change can happen in the service immediately. The access granted at connection time is the boundary for those actions.